Administrators whose Claude Desktop tool settings named `ProposeGoal` did not have to rewrite those entries when v6.6395.0 shipped on 2026-11-17, because the old name remained accepted. The release did replace it as the tool's name in both `builtinToolPolicy` and `disabledBuiltinTools`. In those two managed configuration keys, the name from that version onward was `SetGoal`.